**Keeping every data row tied to its call**

So that the origin of a number is always available, each row of saved market data carries the exact MCP function call that produced it, even when many rows repeat the same text. In `prices.csv` the subject's rows are written first and a peer's rows follow once fetched, as with this line for DUK after the rows for D:

```
DUK,2025-02-19,111.79,get_prices_from_identifiers(identifier='DUK',periodicity='day')
```

The final field is the `source` column, which the S&P Global plugin's `earnings-preview-single` skill in anthropics/financial-services includes in its CSV files.